Does disabling Anthropic's Compliance API for a Claude Enterprise parent organization disable it everywhere in the tenant? Not in every case. The parent centralizes identity, SSO, and SCIM for the workload organizations under it, called linked organizations, yet its switch-off leaves the Compliance API running for one group of them. That group is the linked Claude Console organizations with Enterprise Frontier Safeguards, which can't turn the API off themselves either, because Safety Cases and Access Transparency need it.